Her team is arguing about how their Model Context Protocol (MCP) client and server should talk to each other, and Hana, the platform engineer asked to settle it, realizes she has only ever copied connection settings from a colleague's project. She wants structured lessons on the communication side before she gives an opinion.

In Claude Academy, the course "Model Context Protocol: Advanced Topics" devotes its second part, "Transports and communication", to this subject. The lessons come in this order:

- "JSON message types"
- "The STDIO transport"
- "The StreamableHTTP transport"
- "StreamableHTTP in depth"
- "State and the StreamableHTTP transport"

STDIO has one lesson, while StreamableHTTP has three, including one on state. Since Hana needs to compare the two transports, she opens the course, goes to "JSON message types", which comes right after "Roots walkthrough", and works down the list.